Tokens issued inside a concert ticketing company's SPIRE deployment are trusted by its own services, yet an outside party has no standard place to look up the keys that signed them. The team building a seat-finder assistant on the Claude API needs Anthropic to verify those tokens.

The missing link is the SPIRE OIDC Discovery Provider, a standalone helper that connects a SPIRE trust domain to standard OIDC. It publishes two things: the discovery document at `/.well-known/openid-configuration`, and a JWKS (JSON Web Key Set) endpoint with the trust domain's JWT signing keys.

Once the provider is running, a JWT-SVID, which is SPIRE's signed token form of a workload's SPIFFE identity, validates like any other OIDC token. For Workload Identity Federation (WIF), the team registers the provider's discovery URL with Anthropic as a federation issuer.